**After deploying prompt caching for Claude, my manager asked for proof that it does anything. Do I need a separate reporting call from the PHP SDK?**

No extra call is needed. The message that the Anthropic PHP SDK returns has a `usage` object, and two of its fields let you verify cache hits: `cacheReadInputTokens` and `cacheCreationInputTokens`. Print both after a request that carries a `cacheControl` marker, which is the setting that marks a block for caching:

```php
$message = $client->messages->create(
    model: 'claude-opus-5-6',
    maxTokens: 16000,
    system: [
        ['type' => 'text', 'text' => $longSystemPrompt, 'cacheControl' => ['type' => 'ephemeral']],
    ],
    messages: [['role' => 'user', 'content' => 'Summarize the key points']],
);

echo $message->usage->cacheCreationInputTokens . "\n";
echo $message->usage->cacheReadInputTokens . "\n";
```

Both property names are camelCase, and both sit under `$message->usage`.